**A teammate's Android phone shows Claude 1.261001. Our chats on Claude Enterprise are under our own key, so searching them from that phone is covered too, isn't it?**

The chats are covered, but the search terms might not be. Chat content is encrypted with your customer-managed encryption key (CMEK). Claude for Android builds earlier than 1.261123, which includes 1.261001, send whatever the user types into chat search as part of the request URL, and those words might be recorded in logs that your key doesn't cover.

Have your teammate update the app to 1.261123 or later. Claude for iOS behaves the same way in builds earlier than 1.260916, and updating is the fix there as well.